**I'm building a harness for computer use on the Claude API. I figured scrolling is just done by pressing PageDown. Is that how it's meant to work?**

No. The computer toolset in the Claude API's beta Messages reference has a dedicated `scroll` tool, and its description says: "Do NOT use PageUp/PageDown to scroll." The tool's input type is `BetaComputerScrollInput`. It scrolls the screen at an (x, y) pixel coordinate, and if `coordinate` is omitted it scrolls at the current cursor position instead. An input looks like this:

```json
{
  "scroll_direction": "down",
  "scroll_amount": 3,
  "coordinate": [400, 300]
}
```

Here `scroll_amount` is the number of clicks of the scroll wheel, and `scroll_direction` is one of `"up"`, `"down"`, `"left"` or `"right"`.